A hobbyist who enjoys reading other people's code notices a familiar name among the outside software credited in Anthropic's skills repository. She wants to know which version it is, what license covers it, and where to download the original code.

The third-party notices of the GitHub repository anthropics/skills, in `THIRD_PARTY_NOTICES.md`, answer all three questions. They list **FFmpeg 7.0.2**, Copyright (c) 2000-2024 the FFmpeg developers, as licensed under the GNU General Public License v3.0. The source code location is given on its own line:

```
https://ffmpeg.org/releases/ffmpeg-7.0.2.tar.xz
```

The link names the same version, 7.0.2, as the entry. The full GPL text follows it, and its preamble says the license is designed so that users receive source code or can get it if they want it. The notices cover software that "may be contained in portions of this product."